`/analyze-bond-rv` is the bond relative value command of the LSEG Financial Analytics Plugin, a partner-built plugin in Anthropic's anthropics/financial-services repository. It analyzes a bond's relative value using spread decomposition and scenario stress testing. The plugin's `bond-relative-value` skill holds the domain knowledge for this topic: spread frameworks, the G-spread, Z-spread and OAS (option-adjusted spread) measures, and rich-cheap analysis.